A climbing gym's developer has drafted a two-page preamble that teaches Claude how to format reusable instructions. She plans to paste it in before asking for help packaging the gym's route-grading conventions.

She can delete the preamble. What she wants is an Agent Skill on Claude Platform, and Claude models handle the Skill format and structure natively. A special system prompt is not required, and neither is a separate "writing skills" skill. A direct request returns properly structured `SKILL.md` content, the Skill's main file, with appropriate frontmatter and body.

After grading a batch of routes with Claude in an ordinary conversation, she can write: "Create a Skill that captures the route-grading pattern we just used. Include our color conventions and the naming rules for walls." Her next job is to check the result for unnecessary explanations and try it on a fresh Claude instance that has the Skill loaded.